**The read field and the write field**

`cache_read_input_tokens` reports how many tokens the Claude API retrieved from the prompt cache for the current request. These tokens lie before the cache breakpoint, the point up to which a prompt is cached, and they had been stored already. Its counterpart, `cache_creation_input_tokens`, covers tokens that also lie before the breakpoint but are being stored now, as a new cache entry is created. The first measures reads and the second measures writes.